Two kinds of cause can make a self-hosted Claude Managed Agents server reject an agent with web tools, and the `400` message tells them apart. If it cites a disallowed domain or a maximum content size, edit the agent so that it respects the server's limits on what agents can read. If it closes with wording such as `web_search is turned off`, the server isn't offering web tools at all. Turn on web tools for the server, or keep them off and mark that tool `"enabled": false` in the agent's tool entry.